A security analyst at a media company worries about malicious tool definitions and about how secrets are handled on the firm's Model Context Protocol (MCP) servers. She has two questions: how an attack could be blocked in the protocol, and who inside an organization should be responsible for oversight. Two community groups seem to cover the same ground.

Both do. The MCP Enterprise Interest Group (Enterprise IG) and the Security IG share an interest in runtime security, tool poisoning and credential management, and they divide it by angle. The Security IG focuses on threat models and protocol-level mitigations. The Enterprise IG focuses on the organizational and governance dimensions.

Her question about blocking the attack fits the Security IG, and her question about responsibility and oversight fits the Enterprise IG.